To record finished research for future use, a knowledge base entry should show when it was last verified, how confident the answer is, and when to check it again. The entry opens with the question or topic as its heading and two fields:

```
## [Question/Topic]

**Last Verified:** [date]
**Confidence:** [level]
```

Sections titled Answer, Details, Sources, Related Questions and Review Notes come next, the last covering when to re-verify and what might change the answer. This layout is the documentation format of the `/customer-research` skill in the customer-support plugin of Anthropic's knowledge-work-plugins repository.